A feature-by-role grid built by Luis, a developer on an internal tools team, claims that the sales role cannot chat. Salespeople chat with Claude every day. His code marks a cell only when it finds a row naming that exact feature.

The grid is fed by the Claude API's List RBAC Role Permissions endpoint, which is in beta and restricted to Claude Enterprise organizations. A role can hold a blanket row whose `action` is `capability_access_all` or `capability_access_all_ga`. Code that enumerates per-feature grants should treat such a row as granting every product-feature entitlement it covers, or it will under-report the role's effective access.

Luis expands blanket rows before filling the grid. `capability_access_all` marks every product-feature entitlement except `inference_hooks_inspection`, which needs its own row. `capability_access_all_ga` marks the subset of those for stable features, as it stands at permission-check time. Neither one marks model-access entitlements.